A refused turn can slip past a Claude Managed Agents integration when its detection logic reads a single field or demands that two fields agree. The platform may mark a refusal in only one place: sometimes `stop_details.type` alone says `refusal`, and sometimes `stop_reason.type` alone does. Join the checks with OR, as this TypeScript shows, where the variables hold the `stop_reason` and `stop_details` values.

```typescript
const inReason = stopReason?.type === "refusal";
const inDetails = stopDetails?.type === "refusal";

const tooStrict = inReason && inDetails; // misses single-sign refusals
const refused = inReason || inDetails;
```